# Pre-release sign-off: adaptive thinking in a travel-planning chat

Complete this form before changing thinking behavior in the itinerary assistant, which uses Claude Opus 5 through the Claude Messages API. Adaptive thinking means that Claude chooses on every request whether to reason and how far.

**1. Is the feature's state explicit?**
The Messages API runs adaptive thinking by default. Sending `thinking: {"type": "adaptive"}` enables it wherever the default is off, so one request shape serves both kinds of model. If the change relies on `thinking: {"type": "disabled"}`, confirm that the model accepts that value, because it works only on models that do.

**2. Does `max_tokens` have room?**
Effort sets how readily and deeply Claude thinks. At `high`, `xhigh` or `max`, running through the entire output limit becomes more likely.

**3. Are late turns handled?**
Trip planning conversations run long, and thinking per request tends to decline as they grow. A complex rebooking question near the end should carry its own prompt steer, such as `Please think hard before responding.`

**4. Has the steering text been checked?**
Exact wording matters. Replace a phrase that did nothing with a blunter one. For any text that asks Claude to think less, note which tasks need reasoning, since their quality can drop.

**5. Is the comparison attached?**
Results from the same requests, run with the change and without it, must cover four measures:

- [ ] Latency
- [ ] Answer quality
- [ ] How often Claude thinks
- [ ] Output tokens

Sign only when all five items are answered.